**Forum answer: "My company makes all outbound traffic use a proxy. Do I need my own `fetch` for the Claude TypeScript SDK?"**

*Asked by a developer running `@anthropic-ai/sdk` on Node.js 22.*

You don't have to swap out `fetch` for this. The Anthropic TypeScript SDK can be customized at two depths. The deeper one substitutes the function: you either assign your implementation to `globalThis.fetch` or hand it over with `new Anthropic({ fetch })`. (With neither, the SDK expects a global `fetch` to exist already.) The shallower one leaves the function alone and feeds it extra `RequestInit` options through a `fetchOptions` object. Proxy settings belong to the shallower kind, and the exact option differs by runtime.

For Node.js, the option is `dispatcher`, and its value is a `ProxyAgent` from the `undici` package. Install major version 7 specifically:

```bash
npm install undici@7
```

```typescript
import * as undici from "undici";

const client = new Anthropic({
  fetchOptions: {
    dispatcher: new undici.ProxyAgent("http://localhost:8888")
  }
});
```

Replace the URL with your proxy's address.

The `@7` matters on your version of Node.js. The SDK sends requests with the built-in `fetch`, and on Node.js 22 and 24 that function doesn't work with the `ProxyAgent` shipped in `undici` 8. If your lockfile already lists version 8, change that before you debug anything else.

*Follow-up from the asker: "What if one call needs different settings from the rest?"*

`fetchOptions` is accepted in two places: on the client at creation, as above, and on an individual request. When a call has both, the values given with the request override the ones given to the client. So put the everyday configuration in the constructor and supply the exception only on the call that needs it.